Every Monday, a pop-up retail matching service exports its sublease summaries to a spreadsheet with one column per topic. The export script splits each summary on blank lines and hopes the paragraphs land in the right columns.

A sturdier approach on the Claude API is to ask for tagged sections. Anthropic's sublease example, written in Python for Claude Opus 5.6 (`claude-opus-5-6`), lists the details to extract and then adds this instruction with a sample block:

```text
Provide the summary in bullet points nested within the XML header for each section. For example:

<parties involved>
- Sublessor: [Name]
// Add more details as needed
</parties involved>
```

An XML header here is a named opening tag paired with a closing tag. Since each part of the summary is wrapped this way, a post-processing step can pull the sections out by tag, and every summary follows the same pattern. The export script can look for `<parties involved>` instead of counting blank lines.